**What is Apollo Skills? I saw the name in the Claude plugin marketplace.**

Apollo Skills is a plugin listed in the Claude plugin marketplace. Its one-line summary reads "Agent skills for AI coding agents working with Apollo GraphQL tools and technologies." The longer description on the same listing is more specific about the agent and calls the plugin "Apollo GraphQL agent skills for Claude Code." In plain terms, the plugin supplies agent skills, the intended user of those skills is an AI coding agent, and the subject is Apollo's GraphQL tooling. Claude Code is the coding agent that the Apollo Skills listing names.